**The `from` field of a `fallback` block**

`from` is a `BetaFallbackInfo` object on the `fallback` content block of a beta Messages API response. It names the model that declined at this hop, whose output ends at the block. The form of `from.model` depends on which model declined. When the requested model declined, `from.model` echoes the top-level `model` string the caller sent, whether that was an alias or a canonical id. When a fallback model declined, `from.model` is that model's canonical id.